**Q: How can I tell whether a local session from the Claude Compliance API came from Claude Code or from something else, like the browser extension?**

Read the session's `product_surface` field, which names the product the session ran in. Its values include:

- `claude_code`: Claude Code
- `claude_in_chrome`: the built-in chat of the Claude in Chrome browser extension
- `cowork`: Cowork in Claude Desktop on the user's machine
- `claude_science`: Claude Science

Values that begin with `office_agents` cover Claude for Microsoft 365 and the Claude add-ins for Google Docs, Google Sheets and Google Slides. The field is `null` when the surface was not recorded, and new values appear as coverage expands, so treat any value you don't recognize as opaque.